SSH sessions in the Code part of Claude Desktop handled interruptions better as of v1.37937.0 (2026-08-25). Messages sent while the host was reconnecting were delivered once it came back. An upload of Claude Code to the host survived a brief network pause. Idle sessions stopped showing a false "Lost connection" card. A reconnect reported lost output only when that output truly could not be recovered.